**Worked example: drafting a review with Windmill HR**

Consider a manager who uses the Windmill HR connector for Claude during a review cycle. Windmill is a performance review platform, and the connector lets the manager work with it by asking Claude. The three quoted prompts below are suggestions from the Windmill HR marketplace listing.

*Checking progress.* The manager begins with "Who hasn't finished their reviews in the Q3 cycle?" The connector tracks review cycles and can show who is done and who still needs a nudge.

*Looking at recent work.* Next comes "What did Marcus ship last week?" Windmill HR can pull AI recaps, which are weekly AI-generated summaries of each employee's work. They are surfaced automatically from connected work tools.

*Gathering feedback.* For another report, the manager asks "Summarize the feedback Sarah received this quarter." The connector can query all feedback that has been shared. If more input is wanted, the manager can request feedback about anyone on the team. The same feature set covers giving feedback and shoutouts.

*Consulting personal notes.* Over the quarter the manager has kept private notes, which are running notes about colleagues that nobody except their author can see. They are intended to be ready when review season arrives.

*Writing the draft.* When the manager starts drafting, the connector can pull the full context for the review. The listing names three ingredients of that context: feedback, AI recaps and 1:1 notes.